**A QR code without blocky squares**

Square-edged QR codes may not fit a soft, hand-crafted design. A user who prefers rounded corners can ask Claude for that style when requesting a code that points to a website. The styled code can appear in two forms: as part of the business card layout, and as its own PNG file at high resolution.